Datadog's session at Code with Claude in San Francisco, on how the company built a universal machine tool for Claude Code, opens its description with two adoption figures. According to that description, 90% of Datadog engineers adopted AI coding tools for production work in the four months before the talk. It also says that Claude Code drove two-thirds of that usage.